A finance analyst is reviewing a proposal to put a top-tier model in charge of a large code migration. He fears that every step will be billed at top-tier rates, or that using cheaper models will hurt the result.

Block's early results speak to both worries. In an Anthropic interview dated October 8, 2026, Bradley Axen, Block's Head of AI Capabilities, said of its setup, "The economics work out well." There, Claude Fable 5 is the orchestrator, the model that plans and directs, while smaller worker models like Opus or Sonnet carry out tasks. Axen reported that the orchestrator used frontier tokens for complex, upfront planning and then drove a higher percentage of tokens to the workers, without a drop in quality. He described these as early results. On scale, he said Block might merge a thousand Fable-orchestrated pull requests in any given migration.